Loan decisions at a small lender are taking too long, and its operations manager wonders whether a peer has found a way to speed them up without removing staff from the process. Sachi Shenoy, Chief Data Officer of Pacific Community Ventures (PCV), a Bay Area community lender, described one approach to Anthropic in June 2026. She said: "we've been developing a predictive financial model with AI to augment our underwriters' decisions, so we can get capital to the small business owners who need it faster." Underwriters are the people who assess applications, and the model supports their decisions. Shenoy said AI was accelerating PCV's work "in almost every way, shape, and form," and that beyond lending it was also supporting PCV's impact measurement and management work.